**Keeping marketplace users on one branch or tag**

An operator may want Claude Code users tied to a specific branch or tag of the repository that hosts a plugin marketplace. For a GitHub or git-URL marketplace, the operator tells users to write a hash sign and the ref name at the end of the source when they add it. That is the `#<ref>` form, shown here with a ref named `stable`:

```text
/plugin marketplace add your-org/your-marketplace#stable
```